**What version number goes on `httpx2` in my manifest? I can't tell how it lines up with `httpx` releases.**

It doesn't share their numbering. `httpx2`, the HTTP library under the `anthropic` Python SDK 1.x, has its own version line, which starts at 2.0. Write:

```
httpx2>=2.0
```

You can instead match the version that `anthropic` resolved. This command lists the available releases:

```bash
pip index versions httpx2
```

Never carry a specifier over from an old `httpx` pin: something like `>=0.27` belongs to the `httpx` numbering. You need this entry when your project imports `httpx2` directly, since the package otherwise arrives transitively with `anthropic`.